The new computer use tool on the Claude Platform was tested by a customer whose agents work inside healthcare and insurance systems that have no API. In a quote published by Anthropic, the customer reported: "our longest claims workflow went from 32 minutes to 13, cost per task fell about 30% across every workflow we tested, and completion hit 100%, with no changes to our prompts." The figures are the customer's own, from its own workflows.